# Review comments: test-device checklist for Auto mode checks in Claude Desktop

A colleague drafted this checklist for testing whether an LLM gateway passes through the model provider's Auto mode review:

```text
1. Enable Server-side Auto mode checks for a pilot group in the Enterprise Admin Console.
2. If Auto is unavailable, blame the gateway.
3. Any betas_disabled line in the diagnostic report means the setting is off.
4. Ignore user_switch_off.
```

**Line 1.** The console can't limit this setting to a group. Current versions have it on by default. Where it's off, pick one device not signed in to a console organization, and edit only its profile or the bootstrap server's response for its user.

**Line 2.** When the **Auto** row is missing or says `Disabled by your organization`, check two settings: `autoModeEnabled` must not be `false`, and the device's Claude Code managed settings must not set `disableAutoMode`.

**Line 3.** On a `not_requested` line, the meaning of `betas_disabled` depends on `switch`. With `off`, the setting is off because someone disabled it, its key's value is unreadable, or the key is unset on an earlier version defaulting to off. Turn it on, or update an earlier version. With `on`, the device's Claude Code managed settings or a compliance policy disable experimental betas, which takes priority. Skip that line if `requested` follows. Otherwise check those managed settings for `CLAUDE_CODE_DISABLE_EXPERIMENTAL_BETAS`.

**Line 4.** Both `user_switch_off` and `third_party_switch_off` mean that the `CLAUDE_CODE_AUTO_MODE_SERVER` variable turns off the provider's review. The checklist should say to remove that variable from the test device.